Agent Skills rely on Claude's virtual machine (VM) environment, where Claude has filesystem access, to deliver capabilities that prompts alone cannot. That access lets each Skill exist as a directory holding instructions, executable code and reference materials. The directory is organized much like an onboarding guide you would put together for someone joining your team.